**One square in the correlation grid Claude made looks interesting. How do I see the points behind it without losing the grid?**

Click the cell. In a correlation matrix that Claude builds from your CSV in the Claude app, each cell stands for one pair of variables, and clicking any of them opens a scatter plot for that pair. The scatter appears below the matrix: the grid remains where it was and the detail expands underneath, so you keep both views. With survey data on students, for instance, clicking the cell where attendance meets GPA brings up the attendance and GPA scatter. From there you can ask Claude to split that scatter by a third variable to see whether the relationship holds.